The deployment and deployment run operations of Claude Managed Agents (beta) divide cleanly by HTTP method. The six operations that act on a scheduled deployment, a cron-driven agent, use `POST`. The two that read deployment runs, the records of trigger attempts, use `GET`.

| Operation | Method |
| --- | --- |
| CreateDeployment | `POST` |
| UpdateDeployment | `POST` |
| PauseDeployment | `POST` |
| UnpauseDeployment | `POST` |
| ArchiveDeployment | `POST` |
| RunDeployment | `POST` |
| ListDeploymentRuns | `GET` |
| GetDeploymentRun | `GET` |

UpdateDeployment follows the same pattern as its siblings, so changing a configuration is also a `POST`.